**Downloaded a fresh eligibility file. Who do I run it against?**

*We offer zero data retention (ZDR) on the Claude API. Some end customers were marked on their user profiles last quarter, and a dozen are still waiting. All of them, or just the dozen?*

Just the dozen. A new version of Anthropic's ZDR eligibility list is for end customers you haven't marked yet. The mark is the `efs_edc_20261119` entry in a user profile's `policy_attestations`, and the ones you set last quarter are untouched when Anthropic publishes a version or retires one. You don't need to send them again, even though they name an earlier `elst_` ID. For each of the waiting customers who matches, mark the profile with the ID of the version you just matched against.